**Q: If I approve the Claude app in Slack, am I also handing it our GitHub and Google Drive? I want to know what I'm really signing off on.**

You aren't. Installing the Claude Slack app grants no access to GitHub, Google Drive, a data warehouse or any other system. Credentials for those are provisioned as a separate step by an Owner or a Claude Tag admin of the Claude organization. They're kept on Anthropic's side rather than in Slack. Your approval covers the Slack scopes shown on the install consent screen.